`build-eval`, `prompt-audit`, `hillclimb` and `preserved-thinking-migration` are the four related workflows to which the claude-api skill's `latency-optimize` workflow can hand work over. `latency-optimize` itself cuts time per completed task in Claude API applications. A handover does not carry blanket permission with it: a user's yes to one of these sibling workflows only starts that workflow, and its sign-offs and billed runs each still need their own yes.